**Q: Maven project here. A colleague said 3.27.0 is the version of Anthropic's Java SDK. Can I trust that, and what goes in my `pom.xml`?**

3.27.0 is the version that the Claude API quickstart uses. For the current one, look up the artifact `com.anthropic:anthropic-java` on Maven Central, where it is published. In `pom.xml`, declare the Anthropic Java SDK with groupId `com.anthropic` and artifactId `anthropic-java`. The quickstart also sets `maven.compiler.release` to 25, in line with its requirement of JDK 25 or later. These are the relevant parts of its file:

```xml
<properties>
  <maven.compiler.release>25</maven.compiler.release>
  <project.build.sourceEncoding>UTF-8</project.build.sourceEncoding>
</properties>
<dependencies>
  <dependency>
    <groupId>com.anthropic</groupId>
    <artifactId>anthropic-java</artifactId>
    <version>3.27.0</version>
  </dependency>
</dependencies>
```

If Maven Central lists a newer release, its number goes in the `<version>` element.